**We run Claude Code sessions in a self-hosted environment, so cloning happens on our network. That means we can close GitHub Enterprise Server off from Anthropic completely, right?**

Only the first half is right. By default, sessions in a self-hosted environment do clone GitHub Enterprise Server (GHES) repositories from inside your network instead of from Anthropic infrastructure.

Some steps happen before a session starts, though, and those hosted pre-session flows run on Anthropic's side. The repository picker is one example. For that reason, keep the GHES instance reachable from Anthropic infrastructure for self-hosted sessions too. If a firewall protects the instance, Anthropic's outbound IP addresses are what you allowlist. GHES support in Claude Code comes with Team and Enterprise plans.